**`access_type` across SDK languages**

`access_type` is set to `passthrough` when a platform creates the user profile of an end customer who buys API access from it, under Enterprise Frontier Safeguards (EFS, beta) on Claude Models on Google Cloud (Google managed). Java and PHP spell the field `accessType`, while C# and Go spell it `AccessType`. In the Python SDK:

```python
client = anthropic.Anthropic()

profile = client.beta.user_profiles.create(
    name="Example Co",
    access_type="passthrough",
    policy_attestations={
        "efs_edc_20261119": {
            "type": "list",
            "eligibility_list_id": "elst_011CZkZEw1jJdr7oATSiWoB2",
        },
    },
    workspace_id="wrkspc_01JwQvzr7rXLA5AGx3HKfFUJ",
    betas=["platform-efs-attestation-2026-11-05"],
)
```